**We just signed Example Corp, who will buy Claude API capacity through us. How much Python does it take to get their traffic labeled as theirs?**

Two calls. The first registers the company as a user profile, the Claude API's record of an end customer. The second sends a Messages request that carries the profile's ID.

```python
profile = client.user_profiles.create(
    name="Example Corp",
    access_type="passthrough",
    external_user_details={"reference_id": "cust-123"},
)
message = client.messages.create(
    model="claude-opus-5-6",
    max_tokens=16000,
    messages=[{"role": "user", "content": "Hello"}],
    user_profile_id=profile.id,
)
```

`access_type="passthrough"` fits because Example Corp buys API access from you; a customer that uses your product would keep the default, `application`. Run the first call only once and store `profile.id`, since creation isn't idempotent. It takes a Developer API key or a token with the `workspace:developer` scope, not an Admin API key.